**Q: I've never used AWS Bedrock before. What are the minimum pieces I need to get one reply out of Claude?**

A first API request to Claude on Amazon Bedrock needs three components:

1. A **Bedrock Runtime client**, which connects to the service.
2. A **model ID**, which specifies the model to run.
3. A **user message**, which contains the text you want to feed into the model.

In Python with boto3, the three fit together as shown below. The example uses the inference profile ID for Claude Haiku 4.5 as its model ID, and it assumes your AWS credentials are already set up, because the client signs every request with them.

```python
import boto3

client = boto3.client("bedrock-runtime", region_name="us-west-2")
model_id = "us.anthropic.claude-haiku-4-5-20251001-v1:0"
user_message = {"role": "user", "content": [{"text": "What's 1+1?"}]}

response = client.converse(modelId=model_id, messages=[user_message])
```